While building a Go command-line tool that drafts release notes with Claude, a developer types `anthropic.WithAPIKey` to configure the client and cannot get it to work. She has imported one package and assumed that everything lives inside it.

The Anthropic Go SDK uses two import paths here. The main path, `"github.com/anthropics/anthropic-sdk-go/v2"`, provides the package named `anthropic`, which holds `NewClient` and the message types. Client options, the settings passed into `NewClient`, come from a second path, `"github.com/anthropics/anthropic-sdk-go/v2/option"`. Both `WithAPIKey` and `WithHeader` belong to that `option` package.

```go
import (
    "github.com/anthropics/anthropic-sdk-go/v2"
    "github.com/anthropics/anthropic-sdk-go/v2/option"
)

client := anthropic.NewClient(
    option.WithAPIKey("your-api-key"),
)
```

Her fix is to add the second import and write `option.WithAPIKey`. An explicit key like this is meant only for cases where a specific key must be injected; otherwise `anthropic.NewClient()` resolves credentials from the environment.